Passing validation once does not settle an agent's geo pin in the Claude Managed Agents beta. After the first check, which happens as `inference_geo` is set in the agent's `model` object, the API repeats the check at session creation and then on each turn the session takes. Every one of these checks compares the pinned geography with the workspace's `allowed_inference_geos` list.